# Design note: a custom summarization prompt for on-demand compaction

On-demand compaction (Claude API, beta `compact-2026-09-04`) replaces a conversation's messages with a summary held in a signed `compaction` block. By default the API supplies its own summarization prompt. A non-blank `instructions` string of up to 16,384 characters replaces that prompt completely, so nothing from the default carries over.

```json
{
  "compaction": {
    "type": "summarize",
    "instructions": "Summarize this recipe app design conversation. Preserve every entity and field name agreed so far, and the user's latest open request. Do not call tools; respond with the summary text only."
  }
}
```

**What the prompt should contain.** State what the summary has to retain, and tell the model not to call tools. A summarization call that makes a tool call yields no summary: the response is a 200 with empty `content` and `stop_reason` `"tool_use"`. The remedy is to resend with `instructions` that forbid tool calls.

**What the prompt doesn't change.** Whether or not `instructions` is set, the summarizer reads the entire conversation, including earlier thinking. The call is also held to the same safeguards as every other request.

**Protected values.** On Claude Opus 5.6 and Claude Sonnet 5.6, the default prompt gives three directions about values that a system prompt or system message says not to reveal. Claude is told to leave those values out, to keep the rule that protects each one, and that it may include what the user shared. Because custom `instructions` displace the default, write these same directions into your own prompt. Confidential values can still end up in a summary, so it should not be displayed to end users.

**Length.** A `stop_reason` of `"model_context_window_exceeded"` signals that the summarization prompt had no room. Resend with shorter `instructions` or fewer messages.